**The `auth` object of a Claude Tag Bundle credential**

`auth` is a field in the example response of Get Bundle Credential, the beta Claude API endpoint that retrieves one credential of a Claude Tag Bundle. In that example it looks like this:

```json
{"headers": [{"name": "Authorization"}], "type": "bearer"}
```

The `type` key gives the auth type, `bearer`, and the `headers` array gives the header's name, `Authorization`. No secret value is included.